# Reading `settings.read` lines in the Claude Code debug log

A Claude Code mod's `settings.read` hook returns values when Claude Code reads its settings. If a returned key has no effect, first check which mods get `settings.read` and from which version, then write a debug log and search it:

```bash
claude --debug-file ./mod-debug.log --plugin-dir ./first-mod
```

```bash
grep settings.read ./mod-debug.log
```

The lines fall into two groups.

**The hook didn't deliver an answer**

- `settings.read hook skipped`, following your mod's name, reports that the hook failed. The line includes the error to fix.
- `settings.read bypassed by cc-plugin-sec-default`, with your mod named earlier on the line, reports that the built-in guard skipped the hook. Ask your organization's administrator to install the mod as one of the organization's mods.
- `answered settings.read without next()`, following some mod's name, matters when that mod runs ahead of yours: your hook hadn't run when the line was logged. Turn the named mod off, or ask the administrator to do so if your organization deployed it.

**The answer wasn't applied**

- `settings.read: the answer for <key> is no value the key can hold` reports a value outside the key's schema, for instance by type or range. The refusal covers that one key, which keeps the value merged from the settings sources before any hook answered. The offending hook may belong to another mod.
- `settings.read: the merge never settles for <key>` reports that the listed keys stay at the settings sources' values. Put them in a settings file.
- `settings.read: refused to the engine` reports that Claude Code's request for settings was refused, so your value didn't apply. Find what refused it.